**The no-change control in eval hill-climbing**

A no-change control is an eval run without the candidate change, scored alongside the candidate during a round of hill-climbing a Claude-powered app. It is used when time or an environment change separates the original baseline from the current round. In that situation the decision to keep the candidate is gated against the control's score rather than the stale baseline number. The reason is drift: identical code commonly scores a few points differently between measurement days.